An estimator who says "quote this end to end" or "quote this from the drawing" is asking for the complete path from a customer's request for quote (RFQ) to a drafted quote. So is one who says "run the RFQ chain" or "take this RFQ all the way to a quote," or who names a particular inquiry and asks for the full workflow. Within the Claude for Manufacturing plugin, all of these requests are the intended triggers for the `rfq-to-quote` skill.